**Q: SSH check for the Claude Desktop older-servers change says `no matching key exchange method found`. Fix?**

```bash
ssh -o "KexAlgorithms=-diffie-hellman-*,mlkem*,sntrup*" -o "HostKeyAlgorithms=-ssh-dss*,ssh-rsa*" -p 22 git.example.com
```

Add `ecdh-sha2-nistp521` to the server alongside its current key exchange methods. This is an addition, so the existing methods stay in place. Then run the same command again with your server's name and port, and follow whichever result it gives next. The fix matters for Claude for Government and Claude Desktop on third-party (3P), where commands that Claude runs in chats and tasks will stop connecting to SSH servers that support only older methods such as finite field Diffie-Hellman key exchange. Have it done by January 4, 2027.